Silence, rather than the arrival of the date in the letter, is what usually precedes a filing by the sender of a cease-and-desist demand. That observation comes from the deadline triage step of `/ip-legal:cease-desist`, a skill in the ip-legal plugin of Anthropic's claude-for-legal repository. For this step, the skill has the sender's date recorded while holding that it carries no legal force over the recipient unless a specific statute backs it. Letting the date pass completely unheeded is, in the skill's view, a decision someone makes and not the default course.